**Q: Where do the numbers in the statistics part of the protocol come from when Claude runs Anthropic's clinical-trial-protocol skill?**

They come from a saved sample size calculation. The Step 4 subskill (`04-protocol-operations.md`, in anthropics/life-sciences) has the calculation performed before Section 9 is generated, and tells Claude to use its results throughout Section 9, Statistical Considerations, which is allotted about 600 lines. The results are stored in this file:

```
waypoints/02_sample_size_calculation.json
```

For Section 9.2, Sample Size Determination, the instruction is stricter: Claude is to use exact values from that file. Placeholders in the 9.2 template point to calculation values such as `effect_size`, `alpha`, `power`, `n_per_arm` and `n_total`.